**Creating a scheduled task in Claude**

A scheduled task is a request that Claude runs on a recurring schedule. To create one, describe the task and how often it should run, review what Claude proposes, and click Schedule. If Claude doesn't propose a schedule, open Scheduled, click New task, then Create with Claude. A new task may be set to act without asking for approval, so open it afterward and check its approval mode.